Developers who want Claude to read a chart or pull content from a form while working in Microsoft Foundry can do it with a Messages API request that includes the image. The choice of model is open, because vision on Foundry covers every Claude model. In that API the capability is always on.